Two events stamped with an identical `created_at` time still have a defined position in an organization's activity history on Anthropic's Compliance API: the tie is settled by activity ID. Otherwise the list runs from newest to oldest. It draws on authentication, chats, files, projects, administration, and the platform itself, gathered across the whole organization. The endpoint that returns this ordered list is the Activity Feed.